**Spotting a leaked Claude API key when there are no spans**

*If someone stole one of our keys, would their calls necessarily appear in our OpenTelemetry traces? If not, where would I look?*

They might not appear. A caller can turn off the sampled flag in the `traceparent` header, which leaves out that request's spans, and span delivery is best effort anyway.

Look in the Usage and Cost Analytics API. It also counts Claude API requests that have no OpenTelemetry spans, typically within 4 hours. Group the results by `api_key_id` to see the usage of each Developer API key separately, then check for a key whose usage you can't account for.